**Q: I'm new to this. My Wi-Fi dropped while I had Remote Control on in my normal Claude Code terminal session. Do I have to stop working and restart everything?**

No, keep working locally. Remote Control links your phone or browser to a Claude Code session on your machine, and in an interactive session (as opposed to the `claude remote-control` server mode) what you do next depends on what the terminal shows:

- **No Remote Control failure shown:** Claude Code is still retrying and reconnects on its own when the network returns, so there is nothing for you to do.
- **A Remote Control failure shown:** wait until the network is back, then follow the steps for reconnecting after a failure.